A logistics company summarizes thousands of driver incident reports every night. One business unit builds on AWS and another on Google Cloud, and the lead engineer wonders whether each needs its own home-made queue for overnight work.

Neither does. Batch processing, in which many Messages API requests are submitted together and handled asynchronously, is offered in three places:

- the Claude API
- Claude Platform on AWS
- Claude Models on Google Cloud (Anthropic managed)

Its status is stable on all three, and it covers all models. The AWS unit can therefore submit its reports as Message Batches through Claude Platform on AWS, while the other unit uses Claude Models on Google Cloud (Anthropic managed). In each case the pattern is to create a batch, poll its status, and retrieve results once processing has ended for all requests. Most batches finish in less than 1 hour.